# Interactive user interfaces over MCP

Interactive user interfaces over the Model Context Protocol (MCP) are the subject of an official extension, and a chartered working group concentrates on that extension. Someone who wants to follow the work on Discord looks for `#mcp-apps-wg`, the channel of the group that Ido Salomon, Liad Yosef, and Olivier Chafik lead. That group is named Apps.